**A helpful link makes the file disappear**

Elena's invoicing connector for Claude returns PDFs. To be friendly, her tool also writes "Download it here" followed by the signed address in the text of the result. Since then the file is sometimes missing, or an error appears in place of the result.

In the experimental MCP File Uploads and Downloads extension (expect breaking changes), the address belongs only in the download target under `_meta["io.modelcontextprotocol/files"]`. A copy can cause Claude to leave the file out or replace the result with an error. Elsewhere in the result, Elena must not repeat:

* the URL
* its query string, or a long value from it
* a token from its path
* a header's value

She must also add no other signed link to her storage. The text should only describe the file:

```json
"content": [{ "type": "text", "text": "Offering invoice-1042.pdf for download." }]
```